Truncation in the Claude Messages API doesn't always come from the request's `max_tokens` setting. A response can also fill the context window of the model, and an application should then regard the output as cut off rather than complete. The `stop_reason` for that case is `model_context_window_exceeded`. It is one of five values whose handling changes when Resumable Messages, a beta feature, are enabled on the request.